**Four misconceptions about API keys on Claude Platform on AWS**

Claude Platform on AWS accepts either an API key or SigV4 (AWS Signature Version 4) request signing with AWS IAM. Developers who start with keys often carry these mistaken assumptions.

**"My key from platform.claude.com will work here."** It won't. Keys created in the standard Claude Console for first-party API access are not accepted by the Claude Platform on AWS endpoint. Open the AWS Console, go to **Claude Platform on AWS → API keys**, click **Generate a key**, and copy the value. Supply it in the `ANTHROPIC_AWS_API_KEY` environment variable or as an option when constructing the SDK client.

**"A key lets me skip IAM."** A key requires one more permission than SigV4 does. Principals using either method need `aws-external-anthropic:CreateInference` on the workspace, along with `sts:GetWebIdentityToken` and `sts:TagGetWebIdentityToken`. Key users must also hold `aws-external-anthropic:CallWithBearerToken`.

**"Keys are the main path, and SigV4 is an extra."** SigV4 is the enterprise-native method, and it fits into the IAM policies, roles and auditing that an AWS customer already has. Keys are intended for simpler integrations, such as scripts and local development.

**"My key call didn't register, because the Usage page is empty."** A blank Usage page in the Claude Console just after a first API call is normal. The data can need a few minutes before it appears, so an empty page alone is no reason to regenerate a key.